When naming data that an MCP server offers as a resource, first ask whether an app could get it directly from the web with no MCP server involved. If it could, `https://` is an acceptable start for the address. Otherwise choose a different prefix. Developers exposing a workshop agenda went with `agenda://` because the data was an agenda. This rule for resource URIs comes from the MCP specification.